Allocation, selection and currency effects are the three results that a user gets when asking Claude, through Omega Point, to attribute a portfolio's performance against a benchmark. Each of the effects is measured relative to that benchmark. The analysis is called Brinson attribution, and it is one of the capabilities that Omega Point lists for its connector on the Claude marketplace.